**Are all legacy prompt patterns bad in the same way?**

*My Claude Opus 5 agent is both pricier and sloppier than I'd like. Same root cause?*

Possibly two causes. Anthropic measured individual legacy patterns on Claude Opus 5 in a support-desk evaluation, and they fell into separate groups.

Instructions that the model follows too literally cost money. Dropping "verify twice" reduced cost per ticket, and dropping "be maximally thorough" reduced it almost as much.

Text that no longer fits the model costs accuracy instead. A retired thinking setting, contradictory rules, and a hand-rolled scratchpad that conflicts with the model's own thinking each restored accuracy once removed. Check your prompt for the first group to address the bill and for the second to address quality.